**Q: The `anthropic` Python package is a layer over `httpx`, right? So `anthropic.Timeout` is just `httpx.Timeout` under another name?**

That belief is out of date for version 1.0 and later. Since 1.0, the `anthropic` package, Anthropic's Python SDK for the Claude API, is built on `httpx2`, a different package from `httpx`. Accordingly, `anthropic.Timeout` is `httpx2.Timeout`.

The distinction has practical effects: the SDK rejects objects that come from the `httpx` package, or they fail once a request is made. Using the SDK's own name gives you the right class without importing an HTTP library:

```python
import anthropic

client = anthropic.Anthropic(
    timeout=anthropic.Timeout(60.0, read=5.0, write=10.0, connect=2.0),
)
```